**How screen reader mode in Claude Code presents tables and diffs**

Claude Code's screen reader mode, an opt-in plain-text interface for tools such as NVDA and VoiceOver, changes how two kinds of structured output are written. A table in one of Claude's replies is read as `Header: value` sentences rather than as a grid of box characters. A diff is written as plain text, one line at a time, with `+` on added lines and `-` on removed lines. That diff format lets you hear a proposed change in a file edit approval prompt before you answer.